A maintainer inherits a Windows meeting recorder whose Zoom SDK is a different release from the one her reference material describes. She wonders whether its method lists still apply to her build.

They may not. The Virtual Method Implementation Guide in the partner-built Zoom plugin (anthropics/knowledge-work-plugins) is written for Zoom Windows Meeting SDK v6.7.2.26830, and it warns that different versions may have different required methods. The required ones are the pure virtual methods, marked `= 0` in the headers.

On another version, the guide says to list them from the installed headers:

```bash
grep "= 0" SDK/x64/h/auth_service_interface.h
grep "= 0" SDK/x64/h/meeting_service_interface.h
```

She then compares the output with the guide's lists to identify new or removed methods. Any new pure virtual method needs an implementation in her listener class, since a single missing one results in an abstract class error at compile time.